A trial that may give participants "rescue therapy" needs its protocol to name every medication, treatment and/or procedure that can be provided for that purpose, and to explain how rescue medications are administered. In the NIH/FDA clinical trial protocol template that Anthropic ships with its clinical-trial-protocol skill (the file FDA-Clinical-Protocol-Template.md in the anthropics/healthcare repository on GitHub), this content belongs in Section 6.5.1, titled "Rescue Medicine." Trials without rescue therapy mark 6.5.1 as not-applicable.